**Our nightly job treats every Claude API failure alike and reruns it later. I'd like to separate "slow down" from "your key is wrong". Which TypeScript SDK errors mean what?**

Two exception classes cover those cases. `Anthropic.RateLimitError` means the request was rate limited and should be retried later. `Anthropic.AuthenticationError` means the API key is invalid, so the key is what needs attention.

```typescript
try {
  await client.messages.create({
    model: "claude-opus-5-6",
    max_tokens: 16000,
    messages,
  });
} catch (error) {
  if (error instanceof Anthropic.AuthenticationError) {
    console.error("Invalid API key");
  } else if (error instanceof Anthropic.RateLimitError) {
    console.error("Rate limited - retry later");
  }
}
```

Both extend `Anthropic.APIError`, so any generic branch for that class goes after them. Use `instanceof` for the distinction and never match on message strings.